The general counsel of a logistics company has ten minutes before a meeting and a long report on an expense-fraud allegation. She wants to know whether the first page alone will tell her the outcome.

If the report follows the memo template of the internal-investigation skill, in the employment-legal plugin of Anthropic's claude-for-legal repository, the Executive Summary covers the essentials. It appears first in the memo but is written last. It runs 2-3 paragraphs and contains four things: the allegation in plain terms, a summary of the investigation's scope and methodology, the key findings in bullet form, and the recommended actions. Each bulleted finding is Sustained, Not Sustained or Inconclusive. The evidence behind those findings sits further down, in the Factual Findings section. The memo remains a draft that an attorney reviews and verifies.